**Q: How do I start and stop receiving raw frames from a user in the Zoom Video SDK for Windows?**

Raw frames come through the Raw Data Pipe, the self-rendered path described in the Zoom plugin for Claude (Anthropic's knowledge-work-plugins repository). Call `user->GetVideoPipe()` to obtain an `IZoomVideoSDKRawDataPipe*`. Then call `subscribe` with a resolution and a delegate, which is an object of your own class that implements `IZoomVideoSDKRawDataPipeDelegate` and receives the frames. Handing that same delegate to `unSubscribe` stops delivery. In the plugin's example the delegate class is named `VideoRenderer` and the resolution is `ZoomVideoSDKResolution_720P`:

```cpp
IZoomVideoSDKRawDataPipe* pipe = user->GetVideoPipe();
VideoRenderer* renderer = new VideoRenderer();
pipe->subscribe(ZoomVideoSDKResolution_720P, renderer);

// To stop
pipe->unSubscribe(renderer);
```